With budget season approaching, an engineering manager at a payments firm has limited reading time. He needs to know whether a document on AI agents will help him plan staffing and schedules, or whether it only describes possibilities.

Anthropic's financial services guide to building autonomous AI agents lists four things that readers will learn. The first is how financial services organizations use autonomous AI agents for fraud detection, customer service and more. Next come step-by-step blueprints for building agents with Claude in Amazon Bedrock that work within existing systems. The third item, realistic timelines and team structures that the guide says are "based on what actually works," matches his planning question most closely. Finally, the guide offers stories from Verisk and NBIM, which it presents as showing real results. The blueprints also matter to him because they target systems a firm already runs.